Looking for last month's model costs, the developer of a pet-adoption profile writer checks the Amazon Bedrock console and the Bedrock service charges in AWS. The app calls Claude Platform on AWS, so both are the wrong places to look.

Claude Platform on AWS is billed through AWS Marketplace. It is managed in two consoles: the Claude Console at `platform.claude.com`, which is accessed through the AWS Console, and the AWS Console itself.

Claude in Amazon Bedrock is arranged differently. As an AWS-native service, it is billed as AWS service usage and managed in the Amazon Bedrock console.

For the profile writer, then, charges come through AWS Marketplace, and the way into the Claude Console begins at the AWS Console. The Bedrock console and native service billing would be relevant only if the app also sent traffic to `bedrock-mantle` or `bedrock-runtime`.